**Q: My text chat with Claude on Vertex AI already works nicely. Before I add photo uploads, I'd love to know whether I have to rebuild the conversation flow, maybe with some separate image analysis step?**

You can keep the flow you have, because a conversation with images works just like a text-only one. Your server sends Claude a user message, and that message contains both an image block (the base64-encoded picture) and a text block (your question or instructions). Claude responds with a text message analyzing the image. In the Claude Academy course on Claude with Google Cloud's Vertex AI, an example reply to such a message begins "I see a tall tree". What changes in your code is the content of the user message, which now includes the image block alongside the text.